When the first words seem to be missing from a Claude Messages API reply, check whether the request supplied them. If `messages` ended with an `assistant` message reading `The answer is (`, Claude Opus 4.5 returns only what follows, such as `C`, and the code joins the two into `The answer is (C`. Developers write such an opening to fix a starting format or avoid a preamble. The technique is a prefill, accepted only by Claude 4.5 and earlier models that the platform in use hasn't retired. All other models return a 400 error.